**Which stream event carries the resumption token?**

*Streaming with Claude's Resumable Messages beta. I checked `message_stop`, since it's last, and found no token.*

It arrives one event earlier, in `message_delta`, at `delta.stop_details.resumption`. A paused stream closes with `content_block_stop`, followed by `message_delta` and finally `message_stop`:

```sse
event: content_block_stop
data: {"type": "content_block_stop", "index": 1, "incomplete": true}

event: message_delta
data: {"type": "message_delta", "delta": {"stop_reason": "max_tokens", "stop_sequence": null, "stop_details": {"type": "max_tokens", "resumption": {"type": "available", "token": "Er0BCkYIBxgC..."}}}, "usage": {"output_tokens": 32768}}

event: message_stop
data: {"type": "message_stop"}
```

Here the response paused at `max_tokens` in the middle of block 1. Confirm that the resumption type is `available` before you use the token.